An orphan record puzzles a developer at a semiconductor design house: it shows a change to the hosts that Claude reaches from Slack, yet it names no login. She wants to trace it to its owner.

The record is a Claude Tag proxy rule event in the Activity Feed, where a rule is a domain entry or the hosts and paths that get a Bundle credential. When the event does not name the credential directly, three steps trace it:

1. Find the `ccr_agent_proxy_rule_created` event with the same `rule_id`, if the feed recorded one.
2. Read its `injected_credential_id`. A domain entry's event leaves this field unset.
3. Look for a later `ccr_agent_proxy_credential_rotated` event with that ID in `previous_credential_id`. If one exists, its `credential_id` is the credential's new `id`.

The Claude Tag API is in beta and available to Claude Enterprise organizations only.